**One-time release-pipeline setup**

The release-pipeline setup in the Claude Enterprise Plugins API runs once per plugin and has four steps:

1. Find the marketplace to upload into.
2. Create the plugin from the first build with `POST /v1/organizations/plugins`.
3. Check the content scan of the version to be served.
4. Pin the plugin to that version, which cannot be undone.

A new plugin goes through all four. An existing plugin in a `manual` marketplace, whether pinned or not, begins at step 3 after you decide which version to serve and keep its ID.